Complexity, length, and ambiguity used to put certain problems beyond the reach of earlier models. So which model suits a project like that, or a complete job that a person would need anywhere from hours to weeks to finish? Claude Fable 5 is particularly effective at such end-to-end work, and beyond it, the model is generally more capable than its predecessors on almost all tasks.